**Our support team should trial a plugin while the rest of the company can't get it. I assumed I must enable it org-wide first and then restrict it. True?**

It works the other way around. With the Claude Enterprise Plugins API, leave the organization-wide installation value at `not_available` and give the support team's group a setting of its own, such as `auto_install`, through `POST /v1/organizations/plugins/{plugin_id}/installation_settings/{target}` with the group's `rbac_group_` ID as `{target}`. Only that group's members get the plugin.

When the trial ends, set the organization-wide value and then `DELETE` the group's setting on the same path. Skipping the deletion causes trouble because a group's setting replaces the organization-wide value for its members instead of adding to it. A leftover `available` would keep the support team on `available`, even with `required` set for the organization.